An Allotrope Simple Model (ASM) document is a hierarchical JSON structure for laboratory instrument data, and it divides into two parts. The first, the manifest, links the document to ontologies and schemas. The second, the data, carries the actual measurements and arranges them by technique. This two-part layout is set out in the ASM schema overview of the instrument-data-to-allotrope skill, in Anthropic's bio-research plugin.